Customers deciding whether to let a product bill their Claude organization identify it by its label. A label that leads with the product, such as "Example Analytics for Claude", is the recommended form. Beginning with "Anthropic" or "Claude", beginning with an imitation of those words, or attaching "official" to them isn't permitted. An app lacking an uploaded logo is shown with its initials. The naming rules apply to the **Name** entered in the Claude Console when creating a Linked billing (beta) OAuth app.